**How `cma-sandboxes` runs the sandbox image**

`cma-sandboxes` runs its sandbox image under two restrictions: a non-root user and a read-only root filesystem. This Helm chart gives each Claude Managed Agents (beta) session its own pod on your Kubernetes cluster, and the restrictions mean an agent cannot install packages while a session is under way. The image Anthropic publishes is Alpine Linux carrying `bash`, `curl`, `jq` and the `ant` CLI. Anything more, such as Python or Git, calls for images that you build yourself.